A quality assurance lead named Tomasz is deciding whether to let his team's agent look at their Checkly data. Before approving anything, he wants a list of what the agent would actually be able to see.

Checkly MCP, Checkly's official MCP server, answers this in its Claude marketplace listing. According to the listing, the server allows inspection of seven kinds of things: checks, test sessions, Rocky root cause analysis, result assets, status pages, incidents and account context. Tomasz can compare that list with his team's work. His testers care about test sessions and result assets, the people who debug failures care about Rocky root cause analysis, and the support staff care about status pages and incidents. Each of these appears in the listing's description of what Checkly MCP can inspect.